**Q: I just built my first dashboard in Claude Data. Can my coworkers already see it, or do I have to do something?**

Your coworkers can't see it yet. Everything you make in Claude Data, Anthropic's tool for turning questions about company data into dashboards, data stories, short videos and written summaries, starts out private to you. Nobody else has access until you decide to share it.

To share, open the dashboard and click "Share." You'll find your work in the **Artifacts** tab, where Claude Data saves everything you create. The same private-by-default rule and the same "Share" button apply to the other formats too, such as a Scrollyteller (a scrolling story built from your numbers) or a Visual short (a short video that walks through them).